`anthropic_access` events, which Claude Platform's Access Transparency feature writes to the Compliance API Activity Feed, represent human access by Anthropic personnel and not automated processing. Model serving, safety classifiers and abuse-detection pipelines process an organization's content as part of normal operation, and none of them generates an `anthropic_access` event. Anthropic's automated safety systems work in a secured pipeline that has no interactive human access.